**The HTTPS move for an issuer, in four steps**

An issuer's HTTPS move is required when self-hosted Claude Managed Agents upgrades from 0.17.0 or earlier with an `http://` address (the quickstart's mock sign-in provider aside). The order is:

1. Confirm that each caller's subject is the same at the HTTPS address. Otherwise, stop and follow the new archive's documentation.
2. Add the HTTPS URL to matching rules in your other services.
3. Change the provider's `iss` claim and the running release's `issuer_url` together, since the server refuses all that provider's tokens while they differ.
4. Copy that `issuer_url` into the new release's settings.